Developers who reach Claude through Microsoft Foundry, Claude Models on Google Cloud (either Google managed or Anthropic managed), Claude Platform on AWS, Amazon Bedrock, Amazon Bedrock (bedrock-runtime) or the Claude API can all measure how token spending changes with the effort setting. Stable status on each of those platforms is given for Anthropic's example of comparing effort levels. Its ZDR status is eligible, subject to restrictions for Covered Models.